Mei inherited an agent system whose prompts were written by people who have since left. Some of the instructions read as if they were aimed at an earlier generation of models, and she wants to find them before tidying the main prompt.

For that search, Anthropic's single-agent-loop skill (in the single-agent-loop-kit repository) relies on this command:

```
/claude-api prompt-audit
```

The skill describes it as finding instructions written for older models. It is one of six commands the skill hands work to where they do better than its own step files.

If Mei then edits the main agent's prompt, the skill's general rules apply. Each sentence in that prompt is paid for on every call, each eval run should test one change only, and `change.md` should record exactly what was edited.